Reusing a workspace ARN for every action in a policy is an easy mistake on Claude Platform on AWS. Picture a service account whose statement is bound to one workspace and that later needs to enumerate workspaces. Adding the listing action to that statement does not help, because the ARN has no effect on account-scoped operations. The fix is a separate `Allow` statement with `Resource: "*"`. This applies to `ListWorkspaces` and equally to `CreateWorkspace`.